A solo developer runs a podcast transcript analyzer on self-hosted Claude Managed Agents with Docker Compose. She wants to see which background jobs are still open, using one command that works on both her x86 and Arm hosts.

Those jobs are workflow runs from dynamic workflows, a beta feature in which an agent writes a script that starts many agents. From the directory that holds `docker-compose.yml`, she runs:

```bash
docker compose exec cma-server sh -ec '
  case "$(uname -m)" in x86_64) plat=linux_amd64 ;; aarch64) plat=linux_arm64 ;; esac
  exec "/opt/cma-server/bin/$plat/cma-server" sched -config /etc/cma-server/config.yaml runs'
```

The `case` statement picks the binary: `linux_amd64` when `uname -m` reports `x86_64`, and `linux_arm64` when it reports `aarch64`. The listing of open runs supplies the session ID and run ID needed to end a run.